**Q: Advisor tool, executor is Claude Mythos 5.1. Valid advisors?**

Four models qualify: `claude-mythos-5-2`, `claude-fable-5-2`, `claude-mythos-5-1` and `claude-fable-5-1`. A Claude Fable 5.1 executor has the identical list.

In the Claude API's advisor tool (beta), the executor is the model in the request's top-level `model` field, and the advisor is the model it consults, set in the tool definition. For the two 5.1 executors, that advisor has to be a Mythos or Fable model at version 5.1 or 5.2. Every Opus, Sonnet and Haiku model is excluded, as are Claude Mythos 5 and Claude Fable 5. An excluded choice fails with a `400 invalid_request_error` that names the pair.